The head of a support team at a furniture retailer has budget for one phone integration project and needs to show her director what it could deliver for both agents and supervisors.

For Zoom Phone, the Zoom plugin in Anthropic's knowledge-work-plugins repository, built by a partner, offers a list she can use. Its "Zoom Phone Smart Embed CRM Integration" guide, which covers embedding Zoom Phone in a customer relationship management (CRM) system, names four high-value use cases:

- Click-to-call from an account or contact table.
- Post-call disposition and notes sync.
- SMS follow-up with status tracking.
- Real-time supervisor dashboards using webhook updates.

The guide builds such workflows from Zoom Phone Smart Embed, OAuth-authenticated Phone APIs, and webhook/event ingestion. In her proposal, she presents the first three for agents and the webhook-fed dashboards for supervisors.